# CMEK control and storage control compared

The Claude API's beta Data Controls for Google-managed projects offer two controls for Claude on Google Cloud's Agent Platform: a customer-managed encryption key (CMEK) control and a customer-owned storage control. Their structure is parallel, but the resource and the retirement obligation differ.

| | CMEK control | Storage control |
|---|---|---|
| Type | `BetaGoogleManagedProjectCMEKControl` | `BetaGoogleManagedProjectStorageControl` |
| States | Disabled or enabled | Disabled or enabled |
| Resource set per region | A key in your Google Cloud KMS | Your Cloud Storage bucket |
| Region status type | `BetaGoogleManagedProjectCMEKRegionStatus` | `BetaGoogleManagedProjectStorageRegionStatus` |
| Retired resource type | `BetaGoogleManagedProjectRetiredKey` | `BetaGoogleManagedProjectRetiredBucket` |

**Coverage.** Both controls apply to the project's requests that name no user profile. When a request does name a user profile, the CMEK control covers it if that profile has no key of its own for the project, and the storage control covers it if the profile has no bucket of its own for the project.

**Status.** Each control reports its state region by region through a type with five variants. Not configured, pending and active are three of them for keys and buckets alike.

**Retirement.** A key that a region has retired must be kept usable until the time in its `expires_at`. A retired bucket carries a more detailed instruction: until `expires_at`, the customer is to leave both the bucket and Anthropic's access to it as they were when the bucket passed verification.